The address `https://mcp.vuetifyjs.com/mcp` is a streamable HTTP endpoint for Model Context Protocol (MCP) clients. A client that connects there can query Vuetify 3/4 component and directive APIs, release notes and other Vuetify documentation. The service hosted at this URL is Vuetify MCP, which is listed on the Claude marketplace as the Vuetify ecosystem's official hosted MCP server.